"Album not found" shows up now and then in the logs of a photo-organizing assistant on `claude-opus-5-5`. The Python app uses `asyncio.gather` to run all tool requests from one Messages API reply together, and sometimes adding a photo starts before the album has been created. The developer is sketching a dependency scheduler to prevent it.

A simpler response is available. When a batch of parallel tool calls runs concurrently and one fails because its prerequisite hadn't completed, return a `tool_result` for it with `is_error: true` and the natural error message:

```json
{
  "type": "tool_result",
  "tool_use_id": "toolu_02",
  "is_error": true,
  "content": "Album not found."
}
```

Claude will reissue the call on the next turn. Send this block in the same user message as the batch's other results. The computer use and browser use tools are excluded from concurrent execution: their batches must run sequentially and stop at the first failure.